# Worked example: getting a token and creating a Zoom meeting

This example follows the quick start in `build-zoom-rest-api-app`, the Zoom REST API reference skill of the partner-built Zoom plugin in Anthropic's knowledge-work-plugins repository. It uses Server-to-Server (S2S) OAuth.

**Step 1: request an access token.** Send a POST to `https://zoom.us/oauth/token`. The `Authorization` header is `Basic` followed by the base64 encoding of `CLIENT_ID:CLIENT_SECRET`, and the body is form-encoded.

```bash
curl -X POST "https://zoom.us/oauth/token" \
  -H "Authorization: Basic $(echo -n 'CLIENT_ID:CLIENT_SECRET' | base64)" \
  -H "Content-Type: application/x-www-form-urlencoded" \
  -d "grant_type=account_credentials&account_id=ACCOUNT_ID"
```

**Step 2: read the response.** The skill's sample reply is JSON with four fields. The `scope` value is a list separated by spaces.

```json
{
  "access_token": "eyJhbGciOiJIUzI1NiJ9...",
  "token_type": "bearer",
  "expires_in": 3600,
  "scope": "meeting:read meeting:write user:read"
}
```

**Step 3: create the meeting.** The value of `access_token` takes the place of `ACCESS_TOKEN` in a bearer header, and this time the body is JSON.

```bash
curl -X POST "https://api.zoom.us/v2/users/HOST_USER_ID/meetings" \
  -H "Authorization: Bearer ACCESS_TOKEN" \
  -H "Content-Type: application/json" \
  -d '{
    "topic": "Team Standup",
    "type": 2,
    "start_time": "2025-03-15T10:00:00Z",
    "duration": 30,
    "settings": {
      "join_before_host": false,
      "waiting_room": true
    }
  }'
```

The body in this sample has five top-level fields: `topic`, `type`, `start_time`, `duration` and `settings`. The start time is a timestamp written as `2025-03-15T10:00:00Z`. Inside the `settings` object, `join_before_host` is set to `false` and `waiting_room` to `true`.

One rule governs the path. Because the token came from S2S OAuth, `HOST_USER_ID` has to be replaced with an explicit host user ID or email address. The skill's warning on the `me` keyword in this case is direct: "Do not use `me`."